**Displaying cache hit ratio and misses in a Claude Code status line**

Whether the cache is warm, its hit ratio and its miss count can all be shown in Claude Code's status line through `warm`, `hit_ratio` and `misses`. Next to them are `caching_observed`, `ttl` (a value like `"1h"`), `expires_at`, `requests`, `expected_rebuilds`, `cache_write_tokens`, `miss_recache_tokens`, `last_miss_at`, `last_miss_cause`, `miss_causes` and `recache_tokens_if_cold`. None of this exists before the main conversation's first API response. On Claude Code v2.1.251 and later, the object in the stdin JSON that carries these values is `prompt_cache`.

```json
"last_miss_cause": {
  "causes": ["tools_changed"],
  "tools_added": 2,
  "tools_removed": 0
}
```